**Organization settings in Claude for Government override device policy**

Organization settings for Claude Code are configured on the Claude for Government **Config** page and delivered through the gateway sign-in. Once a user signs in, they replace the Claude Code policy in the device's managed settings, which are the settings an administrator places in a system file, macOS configuration profile, or machine-level Windows policy. Hooks and permission rules are part of what gets replaced. Claude Code still reads the sign-in keys, any `env` variables the organization leaves unset, and the keys it reads from every admin source. Claude Code is in early access in Claude for Government.